**Stopping file edits outside the working directories in Claude Code**

Confining where Claude Code writes takes different tools for different writers. Shell commands need sandboxing. The file tools `Write`, `Edit`, and `NotebookEdit` are covered by a setting that makes them reject any write beyond the working directories, whatever the permission mode, even `bypassPermissions`, while still permitting certain Claude Code files like plan files. That setting does nothing to shell commands, MCP tools, or programs launched by hooks. It is `permissions.blockWritesOutsideWorkingDirectories`, enabled with `true`, and it requires v2.1.314 or later.